Hive's plugin for Claude has three intended uses, as set out in its Claude marketplace listing. The first is answering questions about current work. The second is creating or updating records in the Hive workspace. The third is moving workflows forward. The listing presents these as things a user can do "without switching tools".